Polling for a sign-in result is a pattern to avoid in Sign in with Claude (beta). In it, your back end receives the callback and hands the outcome to an app that is waiting. The flaw is that a matching `state`, the value stored at the start and returned in the callback, doesn't show who approved. Anyone can begin a sign-in, send the link to another person, and be signed in as that person after they approve. Complete the sign-in on the device that started it instead.